**Stress-testing a gateway before launch day**

Before opening his university's deployment of the Claude apps gateway to all staff, Kwame wants to see how it copes with heavy traffic. He would rather not send every test request on to the upstream provider.

Claude Code 2.1.283 added an opt-in `load_test_mode` block to the Claude apps gateway config. In this mode, requests are built and signed but are not sent upstream, and clients receive a canned reply. That lets Kwame load test the deployment, with the building and signing steps still running. Because the block is opt-in, he has to add it to the gateway config himself.

His colleague has a separate question: can the gateway reach Amazon Bedrock's Mantle endpoint? The same 2.1.283 release added an upstream provider named `mantle` to the Claude apps gateway for that endpoint.